Organization Admin is the Claude Console role responsible for two tasks in Google Cloud Storage setup for Enterprise Frontier Safeguards (EFS) customer-owned storage, a beta feature: getting the setup file and connecting the bucket. For Claude Models on Google Cloud (Anthropic managed), the person who fills this role is someone with `roles/claude.admin`, held on the Google Cloud project whose organization will use the bucket.